**Changing the idle timeout for one organization**

*Q: Can my org set a longer idle timeout than the tenant's in Claude for Government?*

No. Session idle timeout, found under Sessions and access on the Config page, signs out inactive members, and lower levels can only shorten it. Config works in levels: the tenant (your agency's deployment) and each organization have the same page, and each level starts from the one above it. Your organization can therefore pick a shorter timeout than the tenant's value, but not a longer one. The tenant's own value is on Config in the tenant view, which tenant administrators manage. Before you edit, check the scope bar at the top of Config to confirm which level you are changing.